To build the Vertex `:rawPredict` URL, the Claude for Office add-in needs `gcp_project_id` and `gcp_region` as path segments. An admin-hosted bootstrap endpoint that answers with `gateway_api_format: "vertex"` must therefore supply both or rely on a lower config layer (manifest params or extension attrs) having set them; `"bedrock"` carries no such requirement. These settings, along with others such as `gateway_url`, `gateway_token` and `aws_role_arn`, keep their manifest names and meanings when returned per user, where they are called provider keys.